# Design note: when a Claude Code plugin is quiet but not working

An empty transcript does not show that every part of a Claude Code plugin is running. Four situations illustrate this, and each has its own place to look for evidence.

**A failure that is shown once.** A hook whose loaded directory has vanished from disk fails with `Failed to run: Plugin directory does not exist: <path>`. Claude Code surfaces that failure a single time per session for each hook event and command. Later silence therefore confirms nothing, and the output of `/reload-plugins` is the thing to read.

**Hooks displaced by a namesake.** Two enabled plugins can share a name, and the other one may register its hooks instead of yours. Your hook then loads without error and never fires. The sign is in `/plugin`: open the plugin's details and check for a note starting `Its hooks.json hooks do not run`. Make this the first check for any silent hook.

**A hook whose run you haven't observed.** To learn whether a hook runs, enable debug logging and provoke its event; asking Claude to edit a file does this for a `PostToolUse` hook. The debug log lists a hook that ran, with its exit code.

**A skipped MCP server.** A plugin may include its server as an MCPB bundle that declares `user_config`. If a required setting has no saved value, or a saved value fails the bundle's own validation, Claude Code does not start that server, although the plugin's other parts work. The message is `Bundled MCP server "<name>" was not started: it needs configuration`. Before v2.1.285, the skip happened without that line.